Some context matters for one body of work and nowhere else. In Claude, a user can describe the requirements and background of a single project so that only the chats inside that project receive them. Conversations outside the project are not covered by this guidance. The feature that works this way is called project instructions.